`ZoomVideoSDKSessionContext` carries the details for joining a session in the Zoom plugin's Windows Video SDK example. The code sets `sessionName`, `userName`, `token` (which holds the JWT) and `sessionPassword` from global `std::wstring` values, then passes the struct to `joinSession`. That call returns an `IZoomVideoSDKSession*`, and the example counts a null pointer as failure.

```cpp
ZoomVideoSDKSessionContext context;
context.sessionName = g_sessionName.c_str();
context.userName = g_userName.c_str();
context.token = g_jwt.c_str();
context.sessionPassword = g_sessionPassword.c_str();

IZoomVideoSDKSession* session = g_sdk->joinSession(context);
```